**Downgrades delay prefix findings**

A downgrade, in Claude's preserved thinking, is a move to a model that cannot read the conversation's `thinking` blocks. Such a move can conceal a history edit, because unreadable blocks are never tested for a changed prefix, but the cover lasts for one request. The edit remains in the history. At the next Claude Fable 5.1 turn it appears as an ordinary prefix break: a 400 when `prefix_mismatch_behavior` is `"error"`, or a `prefix_binding_mismatch` finding when it is `"drop_block"`.